Schema transformation by the SDK is available to Go code that keeps its structured outputs schema in a map such as `map[string]any`. Structured outputs make Claude's response follow a JSON schema included in the request. The condition is that the transformation happens on the beta API. There, the Claude Go SDK transforms the map schema when it is passed through `BetaJSONSchemaOutputFormat()`.